Which deals are most likely to slip, and why, is one of the things a seller can see on an interactive dashboard built by Claude, next to stage-by-stage coverage and account-level drill-down. The seller can request a new stage or close date from there, and Claude writes it to the Salesforce record. For reporting upward, the dashboard is shareable with leadership or teammates, and Claude can write a draft forecast narrative in leadership's expected format. Team-wide versions of these views are open to sales leaders. Anthropic's Salesforce in Claude plugin provides this pipeline review.